**There's an endpoint with no typed method in the Anthropic Go SDK. If I call it anyway, do I lose retries and my other client settings?**

You keep them. The Anthropic Go SDK is typed around the documented Claude API, but the client also exposes `client.Get`, `client.Post` and methods for other HTTP verbs, which let you reach undocumented endpoints by path. The `RequestOptions` configured on the client, such as retries, are respected for these requests.

```go
var (
	params map[string]any
	result *http.Response
)
err := client.Post(context.Background(), "/unspecified", params, &result)
if err != nil {
	panic(err)
}
```

Replace the placeholder `/unspecified` with the endpoint's path. `RequestOptions` are the values from the `option` package that you passed to `anthropic.NewClient`.